The maintainer of a busy internal service spends her weeks on chores: a growing ticket queue, outdated libraries and bug reports from customers. She asks whether an AI helper has to be prompted by a person every time, or whether anyone runs one automatically.

According to Cursor co-founder Michael Truell, people were already doing so. In a Q&A with Anthropic, he said Cursor, the AI coding platform, was seeing folks use coding agents "programmatically, not just interactively," meaning triggered by software instead of only through live back-and-forth with a person. He listed four uses: fixing issues in an issue tracker automatically, addressing customer bugs as they come in, upgrading dependencies as they need to be upgraded, and patching security issues as they're found. Three of those four match the maintainer's weekly chores.